**Where API requests go on Claude Models on Google Cloud (Anthropic managed)**

A firewall rule for Anthropic's inbound ranges, such as `160.79.104.0/23` or `153.61.224.0/22`, isn't the relevant one for API traffic on Claude Models on Google Cloud (Anthropic managed). Requests there reach Anthropic indirectly: they first land at a gateway run by Google Cloud, and the gateway passes them along. The host your network connects to is `claude.googleapis.com`.